# Retiring stale groups in MCP governance

Before SEP-1302 (created 2025-08-05, now Final), the Model Context Protocol (MCP) community ran collaborative groups under two models: the Community Working Groups (CWG) and the Steering working groups. Many groups in both models had gone stale since their creation and no longer served a real purpose.

SEP-1302 answered this with three additions. It introduced the formal concept of a facilitator, an informal role that shepherds or speaks for a group. It allowed a group to have maintainers, official representatives of the MCP steering group, as an option. And it gave community moderators the right to retire groups. The reasoning was that once every group has at least informal leadership, a moderator can easily decide to retire it when everyone agrees to proceed.

Retirement was also part of what "migration" meant for an existing group. Migrating involved acknowledging the SEP and the expectations placed on the group, together with a methodology for possible eventual retirement. In some cases the retirement was to be immediate. After the SEP's approval, each group was to be contacted to confirm that it was on board with the plan.

The suggested migration path named the groups to retire. On the Steering side they were Connection Lifetime, Streaming and Spec Compliance. Spec Compliance came with a remark: the idea was good but the group was stale, and it would be good for someone to spearhead a new Working Group, the deliverable-producing kind of group, on the topic. On the community side the retirements were agent-comms, load-balancing, tool-interfaces and schema-validation. Two community groups, server-identity and security, were not retired but were to merge with their Steering equivalents.

These lists describe the plan as accepted, and SEP-1302 does not track changes made after finalization.